Raising employee productivity and transforming customer experiences are the two halves of what Anthropic's case study calls StubHub's dual AI approach. The customer side, support built on Claude, was the ticketing company's primary use case. On the employee side, StubHub's engineers were running a trial, when the case study was written, of a tool to help developers write, edit and fix code: Claude Code.